Anthropic's clinical-trial-protocol skill lists four disclosable financial interests for clinical investigators in the preliminary protocols it drafts. The first is compensation to the investigator where any payment is tied to study outcome. The second is a proprietary interest in the product, such as a patent, trademark, copyright or licensing. The third is an equity interest in the sponsor exceeding $50,000. The fourth is significant payments of other sorts exceeding $25,000 annually for services not directly related to the study.